**Q: Is there somewhere to stash my app's own user ID when creating a vault, or do I have to cram it into the name?**

Keep the name readable and use `Metadata`. When you create a Claude Managed Agents vault (the store for MCP server credentials) with the Go SDK, `anthropic.BetaVaultNewParams` accepts a human-friendly `DisplayName` and a map of string keys to string values:

```go
vault, err := client.Beta.Vaults.New(ctx, anthropic.BetaVaultNewParams{
    DisplayName: "Alice",
    Metadata:    map[string]string{"external_user_id": "usr_abc123"},
})
if err != nil {
    panic(err)
}
```

This vault is labelled "Alice" and records `usr_abc123` as the external user ID. Because the type is `map[string]string`, a numeric ID must be converted to a string first. The call is in the beta namespace and returns the vault, whose ID is `vault.ID`.